Tier 2 in the Claude for Manufacturing `custom-connector` skill is the community MCP rung of its access ladder, and the skill says it is "searched, not handed back." Claude is told to search for a community MCP with the tools available and report what came back, marked community and unverified. Where the session has no search tool, it says the rung was not checked and why. It must then land on a tier in the same turn and give reasons: Tier 2 found and reviewed, or Tier 3, a scoped API wrapper, because nothing at Tier 2 was found or fit.